**Who does what: me or my customer?**

*Drawing a swimlane diagram. A customer wants an Anthropic program to work through our Claude-based product. Can I do everything server-side?*

You need two lanes. In yours, you create an enrollment link for the customer's user profile and hand it over. The user profile is the Claude Platform record whose ID you send on that customer's requests, and it must already exist. In theirs, the customer opens the link and connects the profile to their own Anthropic organization in the Verification Portal, where organizations apply to programs.

Two conditions belong on the diagram. The customer can use the program through your platform only if their own organization is approved for it. On some cloud platforms, you also have to link your cloud accounts.